**We track every support interaction in HubSpot. Am I right that the ticket-deflector skill's refund example leaves a record on the contact?**

Correct. In the refund-request example for the ticket-deflector skill, from Anthropic's Small Business plugin, the reply is sent via Gmail and a note is then logged on the customer's HubSpot contact. The note starts with "Ticket Deflector" and the date. It records the reported problem, the refund amount issued via PayPal with its transaction ID, and that the reply went out by email. Using the example's made-up data, it reads:

> "Ticket Deflector — 2026-04-23: Customer reported damaged product. Full refund of USD 64.00 issued via PayPal (PP-3847-XXXX). Reply sent via email."